One search tool has two audiences at a small agency: an account manager who reads the results and a script that parses them. The developer does not want to build it twice. The sample tool in the Node/TypeScript guide of the mcp-builder skill (Anthropic's anthropics/skills repository, covering v1 of the MCP TypeScript SDK) takes a `response_format` parameter for this choice. It is a Zod field built on a TypeScript enum:

```typescript
enum ResponseFormat {
  MARKDOWN = "markdown",
  JSON = "json"
}

// field inside the z.object({...}) input schema
response_format: z.nativeEnum(ResponseFormat)
  .default(ResponseFormat.MARKDOWN)
  .describe("Output format: 'markdown' for human-readable or 'json' for machine-readable")
```

The value 'markdown' is for human-readable output and 'json' is for machine-readable output. A caller that leaves the parameter out gets Markdown, because that is the default.